**If Anthropic stops storing our Claude Code prompts, do we lose the admin tooling too?**

No. Zero Data Retention (ZDR) on Claude for Enterprise is meant to give you both: developers use Claude Code with zero data retention, and administrators keep access to management capabilities. Four are available:

- cost controls per user
- the analytics dashboard
- server-managed settings
- audit logs

The analytics dashboard has a limit for ZDR organizations, which see usage metrics only and no contribution metrics. ZDR itself is open to qualified Claude for Enterprise accounts and must be enabled by Anthropic, since the standard plan doesn't include it.